One-value enums were enum types with a single member, which earlier Claude API SDKs generated for a required field that can hold just one value. In the C#, Go, Java, PHP, and Ruby SDK versions for API version `2026-10-21`, those enum types are gone and the fields are constants. `BetaManagedAgentsTextBlockType` in C# and Go is an example of a removed type. The JSON each SDK sends and reads is identical to before.